Fable 5 and Mythos 5, with no minor version after the 5, are called on the Claude API as `claude-fable-5` and `claude-mythos-5`. Both are older versions that are still served. They share one preferred alternative for new work, Claude Fable 5.2 (`claude-fable-5-2`), and that holds for Claude Mythos 5 as much as for Claude Fable 5.